**A callback with no code: wording the failure page**

Some Sign in with Claude (beta) redirects reach your back end with `iss`, `state`, an `error` and an `error_description`, but no authorization `code`. A user declining your app produces this shape. When you write the failure page, keep the message neutral and report only that the sign-in didn't complete, then go no further. Blaming a refusal could be wrong, because a user who can't approve the request triggers the same error value as one who declines: `access_denied`.